**The role is `user`, yet the effort level hasn't moved**

A developer adds an effort `system` message after Claude's tool call, sends back the tool's output in a `user` turn, and expects the new level right away. It doesn't start there. A new level begins at a `user` turn with new input, and one that holds only `tool_result` blocks doesn't qualify, so the change stays pending until such input comes. This is how per-message effort, a Claude API beta on select models, treats tool use.